**Bundle targets as the route to a channel's Bundles**

Targets are a Claude Tag Bundle's attachments to Slack channels and workspaces; a Bundle is a named set of access such as connectors and repositories. Targets matter in audits because the Claude Tag API (beta, Claude Enterprise only) has no endpoint that lists the Bundles of one channel or one workspace. To learn which Bundles reach a channel, list each Bundle's targets and look for that channel or its workspace.